Workspace-level 30-day retention is how an organization with Legacy zero data retention (Legacy ZDR) can use Covered Models during review of its Enterprise Frontier Safeguards (beta) application. Covered Models are the Claude models that require data retention, and an organization with no data retention exemption can use them only with retention. In a workspace with the setting on, Anthropic retains prompts and responses. Approval doesn't switch it off; it persists until you change it on the Console's Data retention page, https://platform.claude.com/data-controls/retention.